**The object returned by `client.files.download`**

`client.files.download(file_id=file_id)` in the Anthropic Python SDK retrieves, through the Files API, the content of a file that an Agent Skill generated. It returns an object with a `write_to_file(...)` method that saves the content to disk. A separate metadata call supplies a filename to pass in.

```python
file_metadata = client.files.retrieve_metadata(file_id=file_id)
file_content = client.files.download(file_id=file_id)

file_content.write_to_file(file_metadata.filename)
print(f"Downloaded: {file_metadata.filename}")
```

The `file_id` comes from the Claude Messages API response in which the Skill ran.